Leftover placeholder text, such as "lorem", "ipsum", "TODO" or a run of x characters, can be caught in a template-based deck with a case-insensitive search:

```bash
python scripts/slide_text.py output.pptx | grep -iE "\bx{3,}\b|lorem|ipsum|\bTODO|\[insert|this.*(page|slide).*layout"
```

If it returns anything, the work isn't done until those items are corrected. Reading the unfiltered output reveals typos, omissions and ordering errors:

```bash
python scripts/slide_text.py output.pptx
```

Together these form the required content QA step for Claude in the `pptx` skill from Anthropic's anthropics/skills GitHub repository.